To switch a user profile's encryption key control or storage control on or off for Claude on Google Cloud's Agent Platform, or to swap the key or bucket that one region uses, send a POST request with the profile's `uprof_...` ID in the path:

```
POST /v1/user_profiles/{user_profile_id}/providers/google/data_controls
```

The ID takes the place of `user_profile_id`. This Claude API operation is in beta and is named Update Google-Managed Data Controls.